**Expressing "refuse these requests" in a Claude Tag Bundle**

To have certain requests refused, you describe them in one object and state the outcome in another. The description goes in `match`, and the outcome goes in `action`, written `{"type": "block"}`. Writing `{"type": "allow"}` instead produces an allow entry. Neither object is optional. The pair, stored under a Bundle, is a domain entry, and if an error message from the Claude Tag API (beta, for Claude Enterprise organizations only) mentions a Bundle Domain, it means this entry.

```json
{"match": {"hosts": ["ads.example.com"]}, "action": {"type": "block"}}
```